Why would an agent meant only for local code edits be able to look things up online? In Claude Managed Agents, the likely cause is a prebuilt toolset declared without per-tool overrides. The bare entry `{ "type": "agent_toolset_20260401" }` switches on all eight built-in tools, `web_search` and `web_fetch` included. Disabling that pair means naming each one in `configs`:

```json
{
  "type": "agent_toolset_20260401",
  "configs": [
    { "name": "web_fetch", "enabled": false },
    { "name": "web_search", "enabled": false }
  ]
}
```